**Q: We're a Terraform shop. Can I deploy Claude apps gateway on AWS with one `terraform apply`?**

It takes two applies with an image push between them. The `terraform/` directory in the `examples/gateway/aws` bundle of the `anthropics/claude-code` repository provisions, declaratively, the same ECS Fargate scope that the bundle's `setup.sh` script covers. Work in this order:

1. Run a targeted apply for the Amazon ECR repository.
2. Build the gateway image and push it to that repository.
3. Run the full apply.

The directory's README covers the variables, remote state and teardown. This Terraform is part of a working example for customer-managed infrastructure, not a supported production deployment, so review and adapt it first.